Twice this month, Silvia Kuznetsov has shipped a change to her inventory tool server that compiled cleanly and then broke when a client called it. She wants a check she can run in seconds before each release.

Anthropic's mcp-builder skill, in the anthropics/skills repository, addresses this in its Node/TypeScript SDK v2 guide. It says to write a self-check script that launches the built MCP server, calls its tools the way a client would, and exits with a non-zero status if anything fails. Because the script goes through the same calls a client makes, it catches breakage that a successful compile does not.

The guide has it run after every change, together with the build:

```bash
npm run build && npm run smoke
```

The guide's sample uses placeholder tool names such as `example_search_users`, so Silvia swaps in her own tool names and adjusts the assertions to her server.